Claims account for 75% of an insurer's cost and underwriting for 25%, which is why a focus on that core was one of five requirements fixed before any model was picked. The other four were speed to value, returns that can be measured decision by decision, production over pilots, and default governance with each action traceable. The company that set these requirements was DXC Technology, and Anthropic's case study reports that Claude cleared them in DXC's own evaluations and benchmarks.